**Claude made a tracked edit in my Word doc that I don't like. Special command to back it out?**

No special command is needed. An edit that Claude for Word made in tracked changes mode can be reverted with Word's standard undo shortcut: Ctrl+Z on Windows or Cmd+Z on Mac.

Tracked changes mode is the mode in which the Claude add-in's edits arrive as revisions, with the old text shown as a deletion and the new text as an insertion. Because of that, you can also reject the revision in Word's native review pane. Review every edit before you accept it. Claude for Word is generally available on Pro, Max, Team, and Enterprise plans.